`extracted_variables` is the dictionary that collects generated values in the Claude Cookbook recipe "Generate synthetic test data for your prompt template", a Python notebook. For each template variable, the recipe looks for a tagged block with that variable's name in Claude's response, `result`. The search covers only the text from the `<variables>` tag onward, and each matched value is stripped of surrounding whitespace before it is stored.

```python
extracted_variables = {}
for var in variables:
    var_match = re.search(f"<{var}>(.*?)</{var}>", result[result.index("<variables>") :], re.DOTALL)
    if var_match:
        extracted_variables[var] = var_match.group(1).strip()
```